A newspaper's archive search reaches Claude Enterprise through an MCP tunnel deployed with Argo CD under the install name `archive-tunnel`. After a token leak, the engineer finds Helm and Docker Compose commands in the response steps, and they use a name that differs from hers.

A few rules apply to the MCP tunnel leak response unless a step says otherwise. Helm commands use `values.yaml` and the name `mcp-tunnel`. An install with another name uses that name in place of `mcp-tunnel` in each of its steps and commands, including those on linked pages. Docker Compose commands run in the install's deployment directory. Installs managed with Argo CD or `kubectl apply`, including Kustomize, follow the Helm instructions wherever the tool has none of its own.

She follows the Helm steps where Argo CD has none, typing `archive-tunnel` wherever `mcp-tunnel` appears.